Thinking blocks on models with preserved thinking are invalidated when something before them is edited. In the Claude SDK tool runner (beta), this covers edits to the system prompt, the tools, or an earlier message that the runner has already sent: the thinking blocks after the edit become invalid. The following request can then be rejected with a 400 error. This can happen even when your request never asked for thinking.